The content-creation skill is one of eight skills included in the Marketing plugin for Claude. It drafts marketing content across channels, namely blog posts, social media, email newsletters, landing pages, press releases and case studies. According to the plugin's listing in the Claude plugin marketplace, it is for use when writing any marketing content.